**Q: What justifies starting a new MCP working group?**

The Model Context Protocol (MCP) project forms a working group when a widely acknowledged problem needs coordinated work. Both parts count: the problem is broadly recognized, and solving it calls for coordination. A working group exists to build a concrete solution, and its output is Specification Enhancement Proposals (SEPs), reference implementations, or stewardship of an endorsed project such as the Inspector, the Registry or an SDK. It lasts until its deliverables are complete. If your topic still needs to be identified and discussed, that is the purpose of an MCP interest group, which produces problem statements, use cases and recommendations.